**The OpenTelemetry settings page in the Claude Console has a Workspace filter. Does it matter what it's set to when I change a destination's coverage?**

Yes, and the right value depends on the task. To edit a destination's full coverage as an admin, leave the filter on **All**, click the destination, change its **Workspaces** section and click **Save**. The second path is for someone with the organization's developer role plus the Workspace Admin role in a workspace. That person sets the filter to their workspace and opens the **More actions** menu in the destination's row, where they can add the workspace to a **Selected** destination or remove it. Claude Platform on AWS has no Workspace Admin role in the Console, so the IAM policy governs that action there.